**Q: Would search in Canopy find a word that only appears in a comment? And can I keep a filter for later?**

Yes to both, as specified. The build plan for Canopy, the JIRA-like app described in Anthropic's archived riv2025-long-horizon-coding-agent-demo repository, calls for full-text search using the MiniSearch library across issue summaries, descriptions and comments. Filters can be saved for reuse and shared by exporting them, and a history of recent searches is kept. For structured queries the plan specifies a JQL-like query language, with clauses such as:

```
status = "In Progress"
text ~ "search term"
```

Clauses can be combined with AND, OR and NOT.